Two wordings in a log can describe one problem: a project that the Claude Compliance API cannot find. Which wording appears depends on the endpoint that was called. Fetching a project's details, listing its attachments, or listing its collaborators yields `No project is found with the provided id.` Trying to remove the project yields `No project found with provided id, or it has already been deleted.`, and that version comes from `DELETE /v1/compliance/apps/projects/{project_id}`. Each arrives with status 404 and the type `not_found_error`.